A final result alone doesn't confirm whether Claude delegated to a subagent or answered directly. To find out in a Claude Agent SDK application, inspect the messages that `query()` streams and look at their tool calls. Delegation shows up as a `tool_use` block, and reading `subagent_type` from that block's input reveals which subagent ran. The block to look for is the one whose `name` is `"Agent"` (`"Task"` before Claude Code v2.1.63), because Claude starts subagents through the Agent tool.